When you quit the Claude Code CLI with `/exit` or its alias `/quit` and later launch `claude` again, the new run has a conversation history of its own, although the project memory in `CLAUDE.md` still applies. To pick up an earlier conversation at the point where you left it, type `/resume` or its alias `/continue`. The unit being closed and reopened here, a single run of `claude` in a directory from launch until exit, is called a session.